Which plugin versions can be rescanned without uploading anything? At most one: the waiting version if the plugin has one, and otherwise the served version. Any other stored version is excluded, including a new build that a release pipeline uploaded through the Claude Plugins API. The mechanism with these limits is the content scan retry in claude.ai, and it is usable only where claude.ai offers it.